**Q: Python got its Google Cloud client through a pip extra. Does TypeScript have something equivalent, or is it packaged differently?**

It's packaged differently, though the client name matches. Both languages reach Claude Models on Google Cloud (Google managed) through the Anthropic client SDK's `AnthropicVertex`.

Python gets it from the `vertex` extra of the `anthropic` package:

```bash
pip install -U "anthropic[vertex]"
```

TypeScript gets it from a dedicated npm package:

```bash
npm install @anthropic-ai/vertex-sdk
```

So the thing to add to a TypeScript project is `@anthropic-ai/vertex-sdk`, while a Python project asks for `anthropic[vertex]`. In either language the client authenticates with Application Default Credentials, which you might need to set up with `gcloud auth application-default login`.